**`claude mcp list` just says "CONNECTION_CLOSED: Connection closed" for my server. Super unhelpful. How do I find out what's really wrong?**

Claude Code's status line reports that an MCP server failed, but not why. A wrong file path, for instance, produces only this:

```plaintext
rooms: uvx --from mcp[cli]==2.4.0 mcp run /path/to/server.py - ✘ Failed to connect — CONNECTION_CLOSED: Connection closed
```

The real error appears when you run the server's start command by hand. That's whatever came after the lone `--` in your `claude mcp add` command:

```bash
uvx --from "mcp[cli]==2.4.0" mcp run /path/to/server.py
```

When the file isn't at that location, the output states it directly: `File not found: /path/to/server.py`.